To keep its database connection count low, a language-learning app placed a pooler between its agent servers and the database, handing out a connection for each transaction. An engineer also wrote the connection strings by hand. Both choices need attention before the upgrade to self-hosted Claude Managed Agents 0.20.0.

The pooler is PgBouncer in transaction mode. A deployment that uses it must change how its servers connect before upgrading, or sessions can end permanently. The same requirement covers the PgBouncer built into Azure, so a team that never installed the pooler itself can still be affected.

The handwritten strings carry a different risk: some forms stop the server from starting. The engineer should check each database connection string that the team wrote, ahead of the maintenance window.